An auditor has just viewed a transaction that passed through an unfamiliar contract and would like to learn how that contract works without composing a new question. The tres-tx-story skill in the TRES Finance plugin for Claude Code ends its widget with a footer route card laid out like this:

```
[function() badge]  via ContractName  · [protocol tag] [protocol tag]  [Explain X ↗ button]
```

The function badge is yellow (background `#FEF9C3`, text `#854d0e`) and shows the function that was called. "via ContractName" names the contract, and the protocol tags follow it. The "Explain X ↗" button supplies the follow-up question by calling:

```
sendPrompt('How does [ContractName/protocol] work?')
```

The bracketed part stands for the contract or protocol in the transaction being shown.